**Q: If I pick quick start in ai-governance-legal, I'm locked into the defaults unless I redo the entire interview, correct?**

No, you can also redo a single part. On the quick start path, the cold-start-interview skill of the ai-governance-legal plugin (Anthropic's claude-for-legal repository) asks only Part 0, which covers role, practice setting and integrations, plus regulatory scope. Everything else in the config is written with `[DEFAULT]` markers. Later you have two options: `--full` runs the whole interview, and `--redo <section>` redoes one part of it.

```
/ai-governance-legal:cold-start-interview --full
/ai-governance-legal:cold-start-interview --redo <section>
```

The quick path's closing message adds that when a skill's output feels off, the cause is usually a default you should tune, and that the skill will tell you which.